**Q: If I notice Claude heading the wrong way partway through a Claude Cowork job, I can fix it without restarting the whole thing, right?**

Right. In Claude Cowork, a panel beside the conversation lists what Claude intends to do, then the files it is reading and writing and the tools and skills it is using. Anthropic's guide to Claude Fable 5 describes that panel as your chance to catch problems and redirect early.

A mistake that you would otherwise find in the finished output shows up there as one wrong step in the plan. You can correct the plan in one sentence, and Claude adjusts without starting over.